`mcpdo` is an experimental command-line client for the Model Context Protocol (MCP). It ships as a second bin in the `@modelcontextprotocol/inspector` package, next to `mcp-inspector`. Its defining behavior is that it connects to an MCP server once and then keeps that connection open. Any shell can run further commands against the open connection without reconnecting, which is comparable to the way `ssh-agent` keeps keys loaded.